**An automated registration still leaves one thing to fetch**

Your customer creates their Enterprise Frontier Safeguards (EFS) bucket by running a file and commands that you hand over: a setup file on Amazon S3, a Terraform file on Google Cloud Storage. Registering with the Admin API doesn't change where you get them. They come from the same tool whose **Connect storage** dialog box has the **Create in AWS** and **Create in Google Cloud** steps, which is the Claude Console.